**Letting a non-engineer try prompts**

The head brewer at a craft-beer subscription company wants to experiment with prompts for tasting notes. The developer who runs the Claude Console organization has been pasting in her prompts by hand and emailing back results, because he doesn't want to hand over keys or payment settings.

The `user` organization role removes that chore. Playground access is part of every role in a Claude Console organization, and `user` grants that and nothing else. Three other roles each add one thing on top of the Playground: `claude_code_user` adds Claude Code, `developer` adds managing API keys, and `billing` adds managing billing.

The brewer gets `user`. The engineer who creates keys for the recommendation service gets `developer`, a colleague working in Claude Code gets `claude_code_user`, and the bookkeeper gets `billing`. Claude Enterprise organizations have a different set of roles.